**Q: I put `Model` and `MaxTokens` straight into `anthropic.BetaToolRunnerParams{}` in Go. Is that the right level for them?**

They belong one level deeper. For the Claude Go SDK's tool runner (beta), which runs tools on Claude's request, the request fields go in a `BetaMessageNewParams` value nested inside `anthropic.BetaToolRunnerParams`. `client.Beta.Messages.NewToolRunner` takes the `[]anthropic.BetaTool` slice first and that struct second. With tools `getWeather` and `calculateSum` already defined:

```go
runner := client.Beta.Messages.NewToolRunner(
	[]anthropic.BetaTool{getWeather, calculateSum},
	anthropic.BetaToolRunnerParams{
		BetaMessageNewParams: anthropic.BetaMessageNewParams{
			Model:     anthropic.ModelClaudeOpus5_6,
			MaxTokens: 1024,
			Messages: []anthropic.BetaMessageParam{
				anthropic.NewBetaUserMessage(anthropic.NewBetaTextBlock("What's 15 + 27?")),
			},
		},
	},
)

finalMessage, err := runner.RunToCompletion(ctx)
if err != nil {
	log.Fatal(err)
}
```

`RunToCompletion(ctx)` returns two values, the final message and an error, so check `err` before reading `finalMessage.Content`.